A property-management company uses Claude Managed Agents to handle tenants' repair requests. Its developer maintains a long hand-written rule list that sorts each action into "go ahead," "refuse," or "ask a person," and the list grows whenever a new MCP tool is connected.

Claude Managed Agents gained a permission policy for this on September 10, 2026. Under the `auto` policy, the server evaluates every agent tool call and MCP tool call, then takes one of three paths: it runs the call, denies it, or pauses for the developer's approval. Because pausing remains a possible outcome, the app still needs a way for someone to approve calls.

To see how a particular call was judged, the developer reads the session's events. The same release added an `evaluation` field to `agent.tool_use` and `agent.mcp_tool_use` events, next to `evaluated_permission`.